**Q: I want Claude to summarize subleases specifically, not legal documents in general. What should the prompt ask for?**

List the aspects that matter for that document type. The Claude Cookbook guide "Summarization with Claude" (published August 7, 2024) does this in a Python function, `guided_sublease_summary(text, model="claude-sonnet-5-5", max_tokens=8192)`. The technique is called domain-specific guided summarization: you give the model a framework built for one kind of document. The prompt names six aspects:

```
1. Parties involved (sublessor, sublessee, original lessor)
2. Property details (address, description, permitted use)
3. Term and rent (start date, end date, monthly rent, security deposit)
4. Responsibilities (utilities, maintenance, repairs)
5. Consent and notices (landlord's consent, notice requirements)
6. Special provisions (furniture, parking, subletting restrictions)
```

This approach fits best when you have a specific use case and already know which values you want extracted.